**How do I get back to a plugin's settings dialog in Claude Code? I typed the wrong URL during install.**

Run this in a Claude Code session, filling in the plugin's name and the marketplace it came from:

```
/plugin configure <plugin>@<marketplace>
```

For a plugin called `my-plugin` from `my-marketplace`, that is `/plugin configure my-plugin@my-marketplace`.

The command works at any time and opens the same configuration dialog that can appear when you install or enable a plugin. The dialog shows the options that the author declared in the manifest's `userConfig` key, each labeled with its `title` and explained by its `description`, so you don't need to edit `settings.json` by hand.